**I'm pretty new to this, so bear with me. My Zoom virtual agent campaign just never fires on our site. A teammate says I should start with the targeting rules. Are they pointing me the right way?**

Your teammate is right. For a campaign that is not triggering, the web troubleshooting guide in the virtual-agent skill of the Zoom plugin (a partner-built Claude plugin in Anthropic's knowledge-work-plugins repository) lists validating the campaign's targeting rules and its page conditions as its first item.

The guide gives a second step as well, which is to inspect the network calls and the config/style responses. A full pass therefore covers both how the campaign is set up and what the page requests and receives.